Unexpected agent behavior frequently has a mundane cause: one of the agent's tool calls failed. For that reason, reviewing tool results is a standard step when debugging a Claude Managed Agents (beta) session. Rather than scrolling the whole transcript for the failed call, a Developer or Admin can open the session from the Claude Console's Sessions page and check the per-tool failures in the Inspector, the viewer's resizable side panel. They appear on its **Tools** tab.